**`advisor_message` entries in `usage.iterations`**

For the advisor tool (`advisor_20260301`, beta on the Claude Messages API), an `advisor_message` entry in the response's `usage.iterations` corresponds to a call that the executor model made to the advisor model. Its `output_tokens` value shows how close that call came to the `max_tokens` cap set on the tool definition. Because the cap applies to each call independently, compare every entry with the cap on its own.